**The Foundry client in the Anthropic PHP SDK: files and skills**

The Foundry client of the Anthropic PHP SDK (`anthropics/anthropic-sdk-php`) gained files and skills in version 1.5.0, released on 2026-11-04. This was the Foundry-specific feature of that release. A later release, 1.24.0 (2026-12-21), added beta to the Foundry client and to the Bedrock Mantle client.